**Design note: base URL overrides on Claude Models on Google Cloud (Anthropic managed)**

Teams that bring existing `ant` CLI scripts to this platform, the Anthropic-operated Claude API reached through a Google Cloud project, often carry URL settings with them. Two families of settings exist, and only one has an effect.

The generic pair, `--base-url` and `ANTHROPIC_BASE_URL`, is not used when `ant` runs against this platform. The platform-specific pair, `--google-cloud-base-url` and `ANTHROPIC_GOOGLE_CLOUD_BASE_URL`, does replace the URL. Whatever address it names receives the Google token, which is the reason to unset a value left over from earlier work.

The same variable changes what the beta SDK clients require. Normally a client needs a workspace ID, read from `ANTHROPIC_GOOGLE_CLOUD_WORKSPACE_ID`. Setting `ANTHROPIC_GOOGLE_CLOUD_BASE_URL` removes that requirement. As a result, clearing a stale base URL can expose a missing workspace ID, because a client with neither value raises an error. The requirement on the client is distinct from what individual routes need: organization-level paths under `/v1/organizations/` and the user profile routes at `/v1/user_profiles` work without a workspace ID.

A base URL is not among the settings listed as selecting the platform in `ant`. Those are the project, the workspace ID and the location, any of them given by variable or flag. The general-purpose `GOOGLE_CLOUD_PROJECT` doesn't count when it is the only one set.

One command remains out of reach however these values are arranged: `ant beta:worker` isn't supported on this platform.